You can `@`-mention an `.xlsx` spreadsheet in a Claude Code prompt and find that Claude knows where the file is but not what it contains. Only the path is passed along for files like this. The same goes for `.parquet`, `.heic`, `.zip`, and other extensions treated as binary, because the Read tool refuses them. Read's error message directs Claude to an alternative, for instance a shell command or a skill built for the file type.